**Fields and senders of `advisor_redacted_result`**

An `advisor_redacted_result` has `encrypted_content` and `stop_reason`, and no `text` field. In the Claude API's advisor tool (beta), it is the `content` type of an `advisor_tool_result` block whenever the advisor model encrypts its output. The models that do so are Claude Opus 5.6, Opus 5.5, Opus 5, Fable 5.2, Mythos 5.2, Fable 5.1, Mythos 5.1, Fable 5, Mythos 5, Sonnet 5.6, Sonnet 5.5 and Haiku 5.5. The encrypted payload can be replayed but not read.